**Q: Can an intermediate CA sign the proxy certificate for our Claude Enterprise MCP tunnel? We picked "Your own server certificate".**

No. Create a self-signed root certificate authority (CA) that meets the tunnel's CA certificate requirements, and issue `tls.crt` and `tls.key` directly from it. Using the domain from the tunnel's page, the certificate names either the wildcard `*.<your-tunnel-domain>` or each route's hostname, such as `docs.abc123.tunnel.anthropic.com` for a route called `docs`.

Dedicate that root to the tunnel. Anyone who holds a connect token can impersonate your proxy if they can get a certificate for your tunnel domain from your CA. The server certificate also has to meet all the server certificate requirements and pass the certificate check before you deploy.